**Removing tools from an in-process teammate, and what can't be removed**

An in-process teammate in a Claude Code agent team keeps `SendMessage` and the Task tools that Claude Code adds for it even when its subagent definition tries to exclude them. Those Task tools are `TaskCreate`, `TaskGet`, `TaskList`, and `TaskUpdate`, added in sessions that have them. Other tools that the definition excludes are dropped from the teammate's set. The field that does the excluding is `disallowedTools`. All of this assumes you have switched on agent teams, an experimental feature that is disabled until `CLAUDE_CODE_EXPERIMENTAL_AGENT_TEAMS=1` is set.